**Q: I came across clinical-note-extract in Anthropic's anthropics/healthcare repo on GitHub. What is it for, and what happens at the very start?**

It is a skill in the repository's healthcare plugin that performs structured extraction from clinical notes: given notes and a schema of variables, it returns one record per note. Step 1 is defining that schema. The user's request is turned into a precise schema object that Step 2 can execute against. The schema is small by design, and most fields need only a description. A request to pull the date of pulmonary function tests, for instance, becomes a single entry whose `desc` reads "date the PFTs were performed", optionally with a date check attached.